**Q: Folders with the Kiteworks MCP Server: what can an assistant actually do?**

An AI assistant connected through the Kiteworks MCP Server, a Claude marketplace plugin that uses the Model Context Protocol (MCP), has five folder operations available in Kiteworks. It can navigate folder hierarchies, create folders, rename them, move them, and delete them. As an example, an assistant could go down through nested folders, create a new one, and move an existing folder to a different place. The plugin's listing presents these under the name Folder Operations, separately from its file management features.